**Q: I remember reading that batch jobs can't use live web lookups. Do I need to run my product-fact checks one by one through the Claude Messages API instead?**

You don't. Requests submitted through the Message Batches API can include the web search tool. The search calls carry the same price as in regular Messages API requests, which on the Claude API is $10 USD per 1,000 searches plus standard token costs for search-generated content.

Plan for timing, though. The Batches API throttles web search requests for each organization to protect shared capacity, so a large batch containing many searches might take longer to complete. Your organization's web search rate limit appears on the Rate limits page in the Claude Console.